Seven checks make up one deal cleanup: the date of the last activity, the next-step field, the stage, the close date, the amount, the contacts associated with the deal, and the hygiene of its notes. None is to be skipped, the findings go to the user as a review list, and nothing is written beyond what the user approves. These are the instructions Claude follows under the cleanup checklist of the `crm-autopilot` skill in Anthropic's small-business plugin.